Both projects show as linked in the Verification Portal, and the lead engineer of a construction-estimating tool wonders what unlocks the next stage of storing contractors' retained Claude prompts in the company's bucket.

The next stage is approval. To offer Enterprise Frontier Safeguards (EFS), in beta (Preview) on Claude models on Google Cloud (Google managed), the company asks its Anthropic account team to approve the organization as an EFS platform, a company that serves Claude with EFS to its own customers. The request gives three things: the organization's name, whether the company will use its own encryption key, and the number of each project that will call Claude with EFS. This command turns a project ID into a project number:

```bash
gcloud projects describe PROJECT_ID --format='value(projectNumber)'
```

When the account team asks, the company accepts the EFS terms for customer use.